A code-review bot on Claude Sonnet 5.5 is about to get fixes for rewriting earlier turns, and the team lead wants a way to show afterwards that they helped. A teammate suggests counting failed requests.

That count overstates the damage, because one stale `thinking` block fails again on every later request that replays it. Preserved thinking requires each block to match the conversation that produced it, and it is measured per conversation. The baseline is two numbers, recorded on the same test slice before any fix:

1. The share of conversations with at least one prefix break, a point where earlier content no longer matches.
2. The turn at which each conversation first breaks.

If the bot already has an eval score, the team writes that down too. It counts as a clean baseline only if those runs got no 400s from the check.